**The per-conversation count for preserved-thinking breakage**

The per-conversation count is the right measure of preserved-thinking breakage on models such as Claude Fable 5.1, Claude Mythos 5.1 and Opus 5.5, where the Claude API checks replayed `thinking` blocks against the conversation that produced them. It asks two things: did this conversation break, and at which turn. A per-request count overstates the damage, because a block invalidated by an edit fails again on every later request that replays it. The per-conversation number is the one that shows whether a fix worked.